One company ships two features on the Claude API: a tabletop-game narrator that writes long scenes across many turns, and a tool that reads a full invoice and returns a category in one call. The developer wonders whether a cost search will end in the same place for both.

Probably it won't. The round-0 diagnostic reads output-token share, turns per task and effort sensitivity, and sorts workloads into two profiles. If the narrator also proves effort-sensitive, it is output-heavy, multi-turn and effort-sensitive, so the winner is expected near the low-effort cells of the top rows (strongest tiers) of the model × effort grid. If the invoice tool proves effort-flat, it is input-heavy, single-shot and effort-flat: the exception class, where per-token price dominates and the walk should step down quickly toward the bottom rows.

These are expectations to verify on each feature's own eval.